`Stream` and `AsyncStream` appear in one of two streaming-related patterns on the inventory for an `anthropic` Python SDK 0.x to 1.x upgrade: `isinstance(` checks against those classes that are aimed at message streams. The other pattern is `messages.parse(stream=...)`, found by looking at any `.parse(` call that passes `stream=`.

```bash
rg -n -F "isinstance(" src/
rg -n -F ".parse(" src/
```

Both searches are broad, so results are filtered by those conditions.